A model string prompt gives Claude two pieces of information: a model's name and its model ID, the exact string that identifies the model. It is meant for LLM-powered apps in which a model string has to be specified. The version for Claude Opus 5.6 is:

```text
When an LLM is needed, please default to Claude Opus 5.6 unless the user requests
otherwise. The exact model string for Claude Opus 5.6 is claude-opus-5-6.
```

To default to another model, substitute its name and ID.